Suppose a handoff from quality to sourcing drops from two weeks to two days while the root cause investigation still lasts a week. Measured in two segments, the gain is legible; blended into a single figure, nobody can tell which half changed. The illustration comes from `supplier-escape-to-alternate-source` in Anthropic's Claude for Manufacturing plugin, which says the second segment is the dead time its chain removes and would otherwise vanish behind investigations legitimately lasting weeks. The middle timestamp that keeps the segments apart is `determination_made_at`.